A marketing intern learns best by tinkering. Looking over an older Anthropic course on prompts, he asks two things: was there a place to try his own wording, and how could he check his exercise answers?

Anthropic's Prompt Engineering Interactive Tutorial provides both. At the bottom of each lesson is an area called the "Example Playground." There, learners are free to experiment with that lesson's examples and see for themselves how changing a prompt can change Claude's responses. For the exercises, the README links to an answer key, which is a Google spreadsheet.

The way to use them is to read a lesson, scroll to the bottom to alter its examples, complete the exercises, and then compare with the key. One caution applies: the tutorial in `anthropics/prompt-eng-interactive-tutorial` is no longer maintained, and the models it was written for have been retired.